**`agent_toolset_20260401` `configs`: limiting web reach**

`agent_toolset_20260401` has a `configs` array in Claude Managed Agents, and from August 19, 2026 that array could restrict which sites an agent's web tools reach. A developer set `allowed_domains` or `blocked_domains` on the entry for `web_search` or `web_fetch`. Each entry was identified by its `name` and typed by an optional `type`. Requests that passed only `name`, `enabled`, and `permission_policy` continued to work.